`actor` and `api_key_id` relate differently depending on key type in Claude's Usage and Cost Analytics API (beta). For a personal key, `actor` is the linked user. For a service account key, it is the linked service account. A workspace key (legacy) links to no identity, so the key itself fills `actor`. In all three cases `api_key_id`, a dimension for Claude Console organizations, holds the ID of the key that was used.